An engineering lead at a company that trains its own large model assumes that a low risk rating for the new customer chatbot will end the legal review. His counsel isn't convinced.

Under the aia-generation skill in the AI Governance plugin of Anthropic's claude-for-legal repository, the risk tier is not the last question in an AI impact assessment. For each applicable regime, Claude checks for transparency obligations that apply regardless of tier: disclosure that a user is interacting with AI, labeling of AI-generated content, and notice to people subject to automated decisions. If the company is a builder providing a general-purpose or foundation model, Claude also researches which provider-level obligations apply, such as technical documentation, training data transparency, copyright compliance and systemic-risk testing. Whether a given obligation reaches the chatbot depends on what that research finds for each regime.